Analytics Agent is a Claude marketplace plugin that gets numbers from a user's data in response to plain-English questions. Its listing states a limit on what it sends: "It only sends SELECT statements." SELECT is the SQL statement for retrieving data. The claim about this limit comes from the plugin's own marketplace listing.